**First steps after `credential_already_exists`**

`credential_already_exists` reports a duplicate in the Claude Tag API (beta, Claude Enterprise organizations only): the Bundle has another credential with identical `allowed_hosts` and `path_prefixes`. The status is `409`, and `error.details.credential_id` identifies the match. When the request was a resend of an earlier add, the match is usually what that first attempt stored, and no further action is needed. In any other situation, read the credential before modifying it. It might contain someone else's secret, and you can't restore that.